**`BetaContainer` and `BetaContainerSkill`**

`BetaContainer` is an object in the Claude API beta Messages reference that holds information about the container used in a request, for the code execution tool. A related object, `BetaContainerSkill`, represents a skill that was loaded in a container, and it is labeled as a response model. The first describes the container itself; the second describes a skill loaded into one.